A real-estate data company reused its concurrent tool runner for a desktop listings program. When Claude asked for a click, some typing and a screenshot in one reply, all three fired at once and the screenshot showed an empty search box.

That reply was a batch action, a feature of the computer use tool (`computer_toolset_20260801`) on the Claude API. Claude can plan a short sequence, such as `left_click`, `type` and then `screenshot`, and return it as several `tool_use` blocks in a single response, each carrying `"toolset_name": "computer"`. The response shape matches parallel tool use, with one difference: the application runs the blocks in order instead of concurrently.

The fix is to take these blocks out of the worker pool and execute them one after another, so that the capture follows the typing.